Two buttons sit in front of Tom, a wedding photographer on a Max plan, and he can't decide which to click. He worries that one will save his conversations but drop what Claude remembered about his editing routine.

The buttons are "Copy to project" and "Download files," the export options for Dispatch, the retired limited beta feature in Claude Cowork. They appear on the "Dispatch is going away" card in Claude Desktop under Settings > Desktop app. Both keep the same three things: his Dispatch memory, his chat history, and a list of his scheduled tasks.

They differ in destination. Copying creates a private project called "Claude Dispatch," while downloading saves a zip file to the Downloads folder. Very long chats keep the newest messages, up to 20 MiB when copying and 64 MiB when downloading. On Max, Tom can do both.